**Q: Claude Approvals is off now, so Claude's old approvals on our open pull requests went away with it, right?**

Don't assume so. GitHub can continue to count the approving reviews that Claude left on open pull requests, so you need to dismiss them yourself. Find every open pull request that Claude approved and dismiss that review in GitHub.

Dismissing those reviews is the last of the four steps for turning off Claude Approvals, the check that reports who still has to approve a pull request. The earlier steps are turning on **Dismiss stale pull request approvals when new commits are pushed** where GitHub requires approvals, removing **Claude Approvals** from the required checks, and turning Approvals off at the scope you chose.